**The lesson package in `k12-lesson-plan-creation`**

`k12-lesson-plan-creation` is one of four agent skills in Anthropic's GitHub repository anthropics/k12-teacher-skills, which holds the skills included with Claude for Teachers. It builds classroom-ready, standards-aligned lesson plans. At Step 5, before making any document and on every path, the skill loads its output contract, the file `references/output.md`. Each rule in that contract is a hard requirement on the content of the documents. Appearance is a separate matter, settled by the rendering file for the path in use: `rendering/claude-artifact.md` or `rendering/docx.md`.

The contract begins by defining the document set. Two teacher-facing documents appear in every package. The lesson plan follows the section structure of the subject file, the skill's guidance for the subject being taught. The observation template explains how to use it, lists the look-fors and the anticipated misconceptions, leaves room to note what each student did, and carries the exit-ticket sort.

Student materials are conditional. They exist only when students hold a printed page, so a K-2 phonics or oral lesson may have none at all. A source-heavy lesson may go the other way and include both student materials and a separate source packet. Any other page the lesson needs, such as cards, a sorting mat or a template, ships with the package.

When a teacher asks for leveled or tiered student materials, the versions are labeled Group A, Group B and Group C. Group A is below grade level, Group B is at grade level, and Group C is above it. The wording about levels stays in the teacher-facing documents.